**Anthropic just approved a customer we marked for Enterprise Frontier Safeguards, but `storage` isn't active yet. Did something break?**

Possibly nothing, if the approval has only just happened. For a customer that your platform marked for Enterprise Frontier Safeguards (EFS), the four entries in the user profile's `programs.efs.features` usually all turn `active` within seconds of approval, but a delay of a few minutes is possible. Those entries are `data_retention_exemption`, `cmek`, `storage`, and `human_review_exemption`.

Give it a short while, then retrieve the profile again from the Claude API with `GET /v1/user_profiles/{id}` and reread each feature's `status`. Onboarding code should allow for that gap.